**How Enterprise Search turns one question into one answer**

Enterprise Search is a plugin in Anthropic's knowledge-work-plugins repository on GitHub. It was designed primarily for Cowork, Anthropic's agentic desktop application, though it also works in Claude Code. Its purpose is to let a person search a company's email, chat, documents and wikis from one place, without switching between apps.

A single query reaches all connected tools simultaneously. With the plugin, Claude decomposes the question, runs targeted searches across every connected tool, and synthesizes what comes back into one coherent answer with source attribution. In this plugin, "sources" are the connected tools, and each one is an MCP connection.

Three skills power the search experience, each with its own responsibility.

*Search Strategy* covers query decomposition and source-specific translation. It takes a question written in natural language and breaks it into targeted searches for each tool. It also handles ambiguity, and it falls back gracefully when sources are unavailable.

*Source Management* keeps track of which MCP sources are available and guides the user through connecting new ones. Managing source priority and handling rate limits also belong to this skill.

*Knowledge Synthesis* combines results from multiple sources into coherent answers. It deduplicates information that turns up in more than one tool, attributes sources, and summarizes large result sets. It also scores confidence, using two criteria: freshness and authority.

Taken together, Search Strategy shapes the searches that go out, Source Management deals with the connections they run against, and Knowledge Synthesis builds the reply from the results.